Each morning a support engineer at an accounting software firm copies overnight test output and customer complaints into a chat window so her AI coding tool can help sort them. She would prefer that it reach those records itself.

Brendan MacLean of the University of Washington's MacCoss Lab, principal developer of the Skyline protein analysis software, advises developers on legacy codebases to build MCP integrations, connections that give Claude access to data, wherever Claude needs real data. His examples are test results, exception reports and support threads. At Skyline, Claude wrote an MCP server in Python that draws from three relational data streams on a LabKey Server, team email, and code with release tags on GitHub. With it, Claude Code generates a daily summary of test failures, exceptions and open support threads that reaches MacLean's inbox before he starts work.